**Turning PR review comments into lasting Claude Code rules**

A correction made during code review can improve all later Claude Code sessions if it lands in the repository's `CLAUDE.md` file, an idea known as "Compounding Engineering". A reviewer who prefers literal unions to enums can capture that rule right in a PR comment: "@claude add to CLAUDE.md to never use enums, always prefer literal unions". Tagging `@claude` this way requires the GitHub Action, which you install by running `/install-github-app` in Claude Code.